"We need something with Zoom for our sales calls," a founder named Dele tells Claude. The sentence could point to several different projects, and a recommendation depends on which one he means.

In the Zoom plugin from the anthropics/knowledge-work-plugins repository, the plan-zoom-product skill sets the opening steps for such a request. Claude is told first to identify the user's actual goal. Next, it classifies the problem as one of these kinds of work:

- automation
- embedded meetings
- custom video
- in-client app behavior
- event delivery
- AI tooling
- support/phone/contact-center work

These two steps come before Claude recommends a Zoom surface, the product or interface to build on, such as the REST API or the Meeting SDK. For Dele, the skill directs Claude to work out what he wants to happen around those sales calls and which category that falls into.